"Remove Widget" takes a Claude-made widget off the iPhone or iPad Home Screen. Touch and hold the widget, tap "Remove Widget," then tap "Remove." The action doesn't delete the widget, and it doesn't stop the widget's scheduled task, which is the job Claude sets up for content such as a morning digest. Widgets made with Claude for iOS are in beta on the Pro, Max, and Ultra plans.